**Does a Messages API call reason unless told otherwise?**

A request to the Claude Messages API generally needs no extra setting for Claude to reason before answering, since that behavior, called thinking, is on by default. Two exceptions call for action. If thinking is off by default for the request at hand, it has to be turned on explicitly, for example with the adaptive type:

```json
{"thinking": {"type": "adaptive"}}
```

If the goal is no thinking at all, the type `"disabled"` does that, provided the chosen model accepts it. Both choices go through one request parameter, `thinking`.